**When the whole model × effort grid costs about $20**

Roughly $20 all-in was the price of a complete Claude model × effort grid in one measured program. With an eval that cheap, skipping cells saves little money. A structured search still has value there, because its procedure can be registered ahead of the runs. On cheap evals, that pre-registrable discipline outweighs the dollar savings as the reason to use the staircase walk.